# Worked example: one audio buffer from Zoom to AssemblyAI

This example follows a single buffer of meeting audio through the sample code in the Linux transcription bot guide of the Zoom plugin, which lives at partner-built/zoom-plugin in the GitHub repository anthropics/knowledge-work-plugins.

**The connection already exists.** Before audio flows, the example class `AssemblyAIClient` has opened a WebSocket to AssemblyAI's real-time endpoint, with the API key in the `Authorization` header:

```cpp
ws.connect("wss://api.assemblyai.com/v2/realtime/ws?sample_rate=32000", {
    {"Authorization": api_key}
});
```

**The buffer arrives.** The Zoom Meeting SDK invokes `onMixedAudioRawDataReceived(AudioRawData* data)` with the mixed audio of the meeting. The bot asks the object for its sample rate with `GetSampleRate()`, which the guide says is typically 32000 Hz, the same number that appears in the WebSocket URL. `GetChannelNum()` reports 1 for mono or 2 for stereo. `GetBuffer()` returns a `char*` to the data, and `GetBufferLen()` returns its length.

**The buffer is handed over.** The callback forwards everything with `transcription_client.send_audio(buffer, buffer_len, sample_rate, channels)`.

**The buffer is encoded and sent.** According to the guide, AssemblyAI expects base64-encoded audio. The method therefore converts the PCM bytes (the raw audio samples) to base64 and wraps the result in a JSON object whose only key is `audio_data`:

```cpp
void send_audio(char* buffer, size_t len, uint32_t sample_rate, uint32_t channels) {
    std::string encoded = base64_encode((unsigned char*)buffer, len);

    json audio_data = {
        {"audio_data", encoded}
    };

    ws.send(audio_data.dump());
}
```

Although `send_audio` accepts the sample rate and channel count as parameters, the message that it sends carries only the encoded audio.